**Matching the retry model to the refusal's category**

Refusals on the Claude Messages API have categories, and Anthropic recommends a model to retry on by category. An app can have the API follow that recommendation automatically, accepting that a category without a recommendation stays refused. The setting is `fallbacks="default"`, part of the server-side fallback beta. A Python SDK call for `claude-opus-5-6` looks like this:

```python
response = client.beta.messages.create(
    model="claude-opus-5-6",
    max_tokens=1024,
    fallbacks="default",
    messages=[...],
    betas=["server-side-fallback-2026-07-01"],
)
```